Facebook Ads by Markifact is a plugin listed in the Claude marketplace. It lets users create, manage and report on Facebook Ads from inside Claude. The maker named on the listing is Markifact, and the plugin appears under two marketplace categories, Marketing and APIs.